**Locked out of Claude Desktop after a sign-in restriction**

On Monday morning the help desk at an architecture firm fills with tickets: nobody can use the Claude app on their computer. On Friday, a technician had pushed a setting to keep staff on the company's account, copying the identifier from an old spreadsheet.

That setting is `forceLoginOrgUUID` in the Claude Desktop policy, which limits sign-in to the claude.ai organization with the given ID. When the deployed value isn't your organization's ID, people in your organization can't use Claude Desktop unless they also happen to belong to an organization with that ID.

Recovery takes two steps. Deploy the correct ID, which is shown in claude.ai admin settings, and then have everyone restart Claude Desktop. For any future rollout, compare the value against admin settings before it goes out to devices.